`SubscriptionFilter` is the Model Context Protocol (MCP) type, in specification version 2026-07-28, that a client passes as `notifications` in a `subscriptions/listen` request. It describes the set of notification types the client may opt in to. Its four fields are all optional: three booleans named `toolsListChanged`, `promptsListChanged` and `resourcesListChanged`, and one array of strings named `resourceSubscriptions`.

```ts
interface SubscriptionFilter {
  toolsListChanged?: boolean;
  promptsListChanged?: boolean;
  resourcesListChanged?: boolean;
  resourceSubscriptions?: string[];
}
```